Two teammates hit a sign-in failure in the middle of long, self-running Claude Code tasks. Marcus, working in a setup where Claude Code handles its own login, found that his finish line had been removed. Ines, working in the desktop app, found hers still in place. They want to know why.

Both were using `/goal`, the command that sets a completion condition for Claude to keep working toward. The outcome of an authentication failure depends on who manages the credentials. When Claude Code manages its own credentials, the failure clears the goal. Marcus has to fix the authentication problem and then run `/goal <condition>` again.

When a host manages the credentials, such as the desktop app or a cloud session, Claude Code leaves the goal active because the host restores access on its own. Ines doesn't need to set her goal again.